The office manager of a small architecture studio, Declan, was made an Admin on the studio's Claude Team plan. Now the company card has been replaced, an invoice is waiting, and two new hires need seats. He finds that he cannot do any of the three jobs.

His role is the reason. On Claude Team and Enterprise plans, billing belongs to Owners and the Primary Owner. Only they can view and pay invoices, add or modify billing methods, and provision new seats. Members with the User or Admin role have none of these permissions.

Declan has two routes. He can pass the three tasks to an Owner or the Primary Owner, or he can ask one of them to change his role to Owner, since modifying roles is also limited to Owners and the Primary Owner.